**Q: I've outgrown my analysis-only agent. I want something in the Claude Agent SDK that inspects code, changes it and runs commands end to end. What tool list covers all that?**

The set for full automation has five tools: `Read`, `Edit`, `Bash`, `Glob` and `Grep`. Compared with the read-only set of `Read`, `Glob` and `Grep`, it adds `Edit` for modifying code and `Bash` for running terminal commands.

Two options accept such a set, with different effects. Passing it as `tools` limits the agent's built-in tools to those five. Listing it in `allowed_tools` (Python) or `allowedTools` (TypeScript) pre-approves the five, while other tools remain callable, subject to your permission mode. The permission mode is the setting for how much human oversight you want.